**Making tool calls match a custom schema**

When your application runs a tool that you defined, it reads arguments from the `tool_use` block, the structured call that Claude returns. To have those calls follow your `input_schema`, add one field to the custom tool's definition: `strict: true`. The Claude API calls this feature strict tool use. In the Python SDK the value is written `True`:

```python
tools = [
    {
        "name": "get_weather",
        "description": "Get the current weather for a given location.",
        "strict": True,
        "input_schema": {
            "type": "object",
            "properties": {"location": {"type": "string"}},
            "required": ["location"],
        },
    }
]
```